# Design note: trust boundaries for an agent on the Claude SDK browser toolset

This note covers an agent built on the browser toolset (beta) in the Claude Python or TypeScript SDK, where a driver operates the browser for Claude.

**Host.** When we run the browser ourselves, every session gets a dedicated container or VM with minimal privileges. The user is non-root, the root filesystem is read-only where the browser permits, and the only host mounts are the configured upload and download directories. The environment carries no credentials, the profile is fresh, and no other tool that Claude can call shares the filesystem.

**Accounts.** Script run through `javascript_exec` acts with the page's authority, so it has the page's cookies, storage, and signed-in sessions. The profile signs in only to accounts whose data and actions we would hand to Claude.

**Network.** With a hosted browser, egress and host isolation belong to the provider, and our egress policy doesn't apply. The driver's request hook is then our sole check on browser requests, so we find out what the provider's network can reach.

**Files.** `BetaLocalFilePolicy` (`BetaNodeFilePolicy` in TypeScript) examines paths on the SDK process's filesystem. It gives no protection to a remote browser, meaning one with a separate filesystem.

**Page output.** Text, screenshots, console and network entries, tab titles, and download names are all untrusted.

**Provider secrets.** Logs, tool results, and error text never include the provider's API key or the session's connection URL, since that URL can hold a key. A provider's session recording is a further copy of all that Claude saw and typed, kept under the provider's retention terms.